**Roughly 100% on one side, roughly 0% on the other**

Two known scores show whether the eval of a Claude application is connected properly. Send something that cannot fail, such as the reference answers, through the runner and grader together, and expect close to 100%. Then send something worthless, such as blank output or the same fixed answer on every case, and expect close to 0%. The first is called the oracle and the second the null. Each has to travel the whole runner-plus-grader path rather than one part of it.